**Pre-unpause work on sandboxes and idle time**

Sandboxes and idle time both need attention before an agent on a self-hosted Claude Managed Agents server is unpaused. Stop any sandbox you suspect, because one that is still running can regain Git and gateway access. Reset the idle time of sessions past their idle limit, because they can lose `/workspace` soon after the unpause. An administrator resets it with an update request that changes nothing, sent after `paused` and just before unpausing, here in Python:

```python
client = Anthropic()

for session in client.beta.sessions.list(
    agent_id="agent_local_011CYm1BLqPXpQRk5khsSXrs", statuses=["idle"]
):
    print(session.id, client.beta.sessions.update(session.id).updated_at)
```